**Q: I log the duration and output token count of every Claude API call. Can I get generation speed from that alone?**

Yes. Fit each call's seconds against its output tokens, separately for each model and setting you want to compare:

```
seconds = a + b per 100 output tokens
output tokens per second = 100 / b
```

The slope `b`, the extra time that extra tokens cost, gives output tokens per second (OTPS). The remainder `a` is the fixed time every call takes, roughly time to first token (TTFT) plus network time.

You can then split an average task: calls per task times `a` is the time from calls, and output tokens times `b / 100` is the time from tokens. A Claude Cookbook measurement published November 2, 2026 used this method and found 153 OTPS for Opus 5.5 at medium effort.